Things a worker would never say to a boss do get said to an anonymous survey. That observation appears in Anthropic's customer case study about a lender that returns those answers to small business owners after taking the names out. The lender is Pacific Community Ventures, which runs its surveys among small business owners and their workers as part of its national Good Jobs Community of Practice program.